**We blocked a developer's agent from our ticket MCP server, following every step. So the developer is blocked too, right?**

Only the agent is. A workload authorization grant, in beta for self-hosted Claude Managed Agents, is a short-lived JWT that identifies an agent, not a user, and the steps for stopping access work at that same level. Those steps remove the MCP server's entries and toolsets, have the authorization server refuse the agent and its subagents and revoke their tokens, restart the servers, and revoke other vault credentials for that MCP server. After all four, the author can still use other agents that the authorization server allows. Keep in mind that whoever can start or message an agent's sessions uses that agent's access.